Toward the end of 2025, a team making an automated reviewer for circuit-board firmware needed one model that could read schematic images, reason about specialized code, and work through a desktop flashing tool. Earlier Opus models had looked too expensive for daily runs.

Claude Opus 4.5, which Anthropic launched on November 24, 2025, matched that mix of needs. At release it was Anthropic's most intelligent model, positioned for complex specialized tasks, professional software engineering, and advanced agents. The launch reported step-change improvements in three areas the team cared about: vision for the schematics, coding for the firmware, and computer use for operating the desktop tool. Opus 4.5 also came at a more accessible price than previous Opus models, which addressed the budget objection. A later model, Claude Opus 4.6, followed on February 5, 2026.